An Anthropic program that your organization already holds approval for can start to apply to an AWS account, Google Cloud project, or Azure subscription once you link it, which is the reason to leave out accounts that shouldn't have the program. Approval itself is granted program by program, and certain programs add access levels switched on per account. Creating a linked cloud account on Claude Platform doesn't replace that approval.